**We're drafting a study with the clinical-trial-protocol skill from Anthropic's healthcare repo, and I'm curious what it says about who gets enrolled and where the study runs. What ends up in the summary table for that?**

Two rows of the Synopsis, the two-column table in Section 1.1, handle this. The Study Population row gives the target enrollment written as N=X, the age range, and the health status of participants, meaning healthy volunteers versus patients. It also carries a summary of key inclusion criteria and a summary of key exclusion criteria, each 1-2 sentences long.

The Description of Sites row states whether the study is multi-site or single-site, gives the geographic location (US sites or international, with countries specified), and gives the approximate number of sites.